**Can Anthropic call my server when a Managed Agents session changes state? And does the callback include the whole event content?**

Yes to the first, no to the second. Claude Managed Agents supports webhooks: when a session goes through a state transition, Anthropic sends a POST to your HTTPS endpoint. You register the webhook in the Console.

The payloads are thin and hold IDs only, so don't build a handler that expects the agent's messages in the body. For the session's events themselves, use the paginated list at `GET /v1/sessions/{id}/events` or the stream at `GET /v1/sessions/{id}/events/stream`. Webhook payloads are also HMAC-signed, meaning they come with a keyed signature.